The performance-report skill in Anthropic's Marketing plugin gives metric lists for an SEO/organic channel report and for a content performance report. The SEO/organic report tracks organic sessions, movement in keyword rankings, pages indexed, backlinks acquired and top-performing pages. The content performance report tracks pageviews and unique visitors, time on page, bounce rate, social shares, conversions attributed to content, and the top and bottom performers.